**Listing federation rules or defining a new one**

To see an organization's federation rules in the Claude API, send `GET` to `/v1/organizations/federation_rules`, the List Federation Rules endpoint. To define another rule, switch the method to `POST` and keep the path unchanged, which calls Create Federation Rule:

```
POST /v1/organizations/federation_rules
```

Authentication is the same whether listing or creating: an OAuth access token scoped to `org:admin` is needed, and an Admin API key will not be accepted in its place.